**Two webhooks landed close together from my multiagent Claude Managed Agents session, `session.thread_idled` and `session.status_idled`. Double delivery, or two separate things?**

They are separate events, and one budget cap can cause both. `session.thread_idled` is sent for child (subagent) threads that are waiting for input or that paused because the session reached its budget cap. When the whole session pauses at the cap, `session.status_idled` fires as well, and the stream's `session.status_idle` event carries `stop_reason: budget_reached`.

There is one exception to plan for. If another thread is waiting on a tool ask, that ask outranks the cap at the session level, so the session's idle event doesn't report `budget_reached` even though a child thread paused at the cap.